**What should an operations runbook track over time for a Claude Enterprise MCP tunnel?**

*Experienced SRE here. Tunnel is deployed and stable. Before I close the ticket, is there anything that ages out or that we could outgrow?*

Plan for both. Credentials for MCP tunnels in Claude Enterprise have lifetimes, so the runbook shouldn't assume that they last indefinitely. The limits for these tunnels also include maximums, which matter as you plan for growth. The **Limits and credentials** reference for Claude Enterprise MCP tunnels lists the credential lifetimes and the maximums, so copy the actual figures from there rather than estimating.

A related item concerns members' OAuth connections. With the **Tunnel OAuth configuration** connector setting, include `offline_access` in **Requested scopes** if the authorization server's metadata lists it, so that members stay connected.